**Q: In the Zoom plugin's "Meeting Details with Event Subscription" use case, the webhooks skill comes first and the REST skill second, right?**

The listed order is the reverse. This use case, part of the partner-built Zoom plugin in the `anthropics/knowledge-work-plugins` repository, chains two skills. First comes **zoom-rest-api**, whose purpose is to retrieve meeting details. Second comes **webhooks**, whose purpose is to subscribe to meeting events and receive them.

The confusion is understandable, because the guide's flow begins with a one-time setup step in which the event subscriptions are configured. At runtime, though, the sequence matches the skill order: the app fetches the meeting with zoom-rest-api, then receives events such as `meeting.started` through webhooks.